Priya, a graduate student switching to Claude, asked her old AI assistant, "What do you know about me?" and got a three-line summary that dropped most of her research context.

Claude's memory import starts with a fuller export from the current AI service, and Anthropic recommends a prompt written to gather all context in one chat. Priya runs it in the old service. It asks for every stored memory and any context learned from past conversations, output in a single code block for easy copying, with each entry formatted like this:

```
[date saved, if available] - memory content
```

The prompt tells the service to preserve her words verbatim where possible, not to summarize, group or omit entries, and to confirm after the code block whether the set is complete or any remain. Claude's import flow displays this prompt. Imports are experimental and may not always be incorporated.